**Approving calendar edits from a phone**

Between showings, Rochelle, a real estate agent, uses Claude on her phone to move appointments in Google Calendar. A wrong time would send a buyer to a locked house, so she wants Claude to check with her before each edit.

The setting she needs is **Permission mode**. If the message box has this setting, she selects **Manual**, which can also read **Manually approve**. In Claude for iOS and Android, she selects **+** to find it. She should do this before asking for a change, since new conversations can start in **Auto**, a mode in which Claude can change the calendar without asking first.

Two other settings matter as well: the Google Calendar connector's **Tool permissions**, where tools that make changes should stay at **Needs approval**, and the separate approval mode of each scheduled task.